When a resident moves out, the Python backend of an apartment building's parcel-locker app should end its standing access to that person's Claude account.

That access rests on a sign-in connection, the lasting link made by signing in with Claude (beta). Posting JSON to the revocation endpoint with `httpx` unlinks it. Send the resident's newest refresh token as `token`, and include the client ID and client authentication, here a client assertion read from a file:

```python
import os
from pathlib import Path

import httpx

assertion_file = Path(os.environ["CLIENT_ASSERTION_FILE"])

response = httpx.post(
    "https://auth.claude.com/v1/oauth/revoke",
    json={
        "token": os.environ["USER_REFRESH_TOKEN"],
        "client_id": "clid_01ABcDeFgHiJkLmNoPqRsTuV",
        "client_assertion_type": "urn:ietf:params:oauth:client-assertion-type:jwt-bearer",
        "client_assertion": assertion_file.read_text().strip(),
    },
    timeout=10,
)
print(response.json()["revoked_connection_ids"])
```

On success, `revoked_connection_ids` lists the connection that ended, and an empty list means nothing was unlinked. The unlink can't be undone.